**The `apikey_` ID on a Claude Tag event**

An `apikey_` ID on a Claude Tag event in the Activity Feed is the ID of an Enterprise Admin API key. It comes with an actor of the kind `api_actor`, which is the actor on events that originate from the Claude Tag API. That API is in beta, and only Claude Enterprise organizations have it.